A property manager takes repair requests from tenants through a Jotform form. On Monday morning he wants to read what came in over the weekend, entry by entry, so he can decide which apartment to visit first. An average or a summary would hide the details he needs.

The `list-submissions` skill in Form Creator, a plugin in the Claude marketplace, is meant for this case. According to the listing, it shows the responses that a form received, such as the latest entries or the ones from a date range. It is for use when the user wants to see or read individual submissions.

He could ask for the latest entries or name the weekend's dates. Counts, averages and trends belong to another skill in the plugin, `analyze-submissions`.